**Keeping Claude artifacts on approved networks**

A Claude Enterprise organization that wants its artifacts reachable only from approved IP addresses should open Organization settings > Artifacts and switch off both **External sharing** and **Email invitations outside your organization**. Any artifact that was allowed for external sharing individually remains available from unapproved addresses. The step is needed because an artifact shared beyond the organization isn't restricted by IP allowlisting, the network access control offered only on Enterprise plans.